**Keeping a chat in view while editing files**

Marcus, a technical writer, copies Claude's outline into a scratch note so that he can see it while he works elsewhere in the app. He has also lost small edits by forgetting to save files in a coding session.

Claude Desktop v2.37337.1 (2026-10-13) added a feature for each problem. "Open in new window" for chats lets a conversation stay open in its own window beside the main window, so the outline chat can sit next to whatever he does in the main one. In Code, the release added Auto save to the Files pane editor.

If Marcus later prefers to decide when a file is written, the Files pane menu has an option that turns Auto save off.